The `ant` CLI does not support Claude Models on Google Cloud (Google managed), the Claude offering that Google operates as part of Google Cloud's Agent Platform. Developers on this offering call Claude with the Anthropic SDK, for example through `AnthropicVertex` in Python or TypeScript, or send requests with cURL.